A finance lead at a design agency wants one report showing, for every colleague, how much they are allowed to spend with Anthropic and how much they have used so far. Her infrastructure is already defined in Terraform.

The Anthropic Terraform provider, installed from `anthropics/anthropic`, has a data source for this: `anthropic_beta_effective_spend_limits`. It reports each organization member's effective spend limit and spend so far per period, and returns them as rows in a read-only list called `items`.

```hcl
data "anthropic_beta_effective_spend_limits" "report" {}
```

`terraform init` installs the provider from the Terraform Registry when the configuration uses `source = "anthropics/anthropic"`. The provider is public beta, pre-release software, and there may be breaking changes that require updates to her configuration.